**`tunnel.id` replaces `api.wif.tunnelId` in chart 2.0.0**

`tunnel.id` is where the tunnel ID lives from version 2.0.0 of Anthropic's Helm chart for Claude Platform MCP tunnels (research preview); chart 1.x used `api.wif.tunnelId`. Before upgrading from 1.x, move the `tnl_...` value to the new key in `values.yaml` and delete the old key. Leaving `tunnel.id` unset is also safe, since the setup component (the chart's provisioning Job) reuses the ID stored in the `mcp-tunnel` Secret when it re-runs. The explicit move keeps the values file accurate.

```yaml
tunnel:
  id: tnl_...   # previously api.wif.tunnelId
```